**Q: If I set `readOnlyHint: true` on a tool, the MCP TypeScript SDK will block it from writing anything, won't it?**

It won't. Tool annotations are hints for clients, which might use them to auto-approve read-only tools or to confirm destructive ones. They never change how the SDK runs the tool. The v2 guide in Anthropic's mcp-builder skill lists four annotations and when each is `true`:

- `readOnlyHint`: the tool does not modify anything.
- `destructiveHint`: the tool may delete or overwrite data.
- `idempotentHint`: the tool can be repeated with the same arguments with no extra effect.
- `openWorldHint`: the tool talks to an external system, as most API tools do.